Say you want one server to hear about `vault.created` and `agent.archived` from Claude Managed Agents (beta), and nothing else. You list those two `data.type` values on an endpoint, because an endpoint receives only the events it subscribes to. Besides the list, the endpoint has a URL and a signing secret, and it is scoped to a single workspace. Set it up on the Webhooks page of the Claude Console, `platform.claude.com/settings/webhooks?workspace=default`, after choosing the right workspace with the workspace picker.